**Q: I'm brand new to Claude. I've photographed my lecture notes and the pictures are sitting in a folder on my computer. How do I get them into the conversation?**

There are two ways to upload files to a Claude chat. The first is the (+) button in the chat bar: click it, browse to your files, and select the ones to upload. The second is drag and drop: pull the files from your folder into the chat box area and release them there. Either method works for the files used in making course materials, such as a JPEG photo of handwritten notes or a PDF of your class syllabus. With the files added, describe the document you want Claude to create from them.